A teammate's patch for a sports statistics agent, written in TypeScript on Claude Sonnet 5.6, is meant to drop outdated score lookups from a long session. The patch names `compact_20260112` as the way to clear them.

That identifier is the wrong one for the goal. On the Claude API, `compact_20260112` with beta `compact-2026-01-12` is compaction, a separate feature that summarizes. Dropping stale content is context editing, which removes it without a replacement. Context editing is in beta under `context-management-2025-06-27`, is called through `client.beta.messages.*`, and has two strategies: `clear_tool_uses_20250919` for old tool results and `clear_thinking_20251015` for thinking blocks. For the score lookups, the patch needs:

```json
{"context_management": {"edits": [{"type": "clear_tool_uses_20250919"}]}}
```

Claude Sonnet 5.6 gets no warning before tool results are cleared. The team should test that it saves what it needs to memory in time, or list the tool in `exclude_tools`.